The Claude Code extensions for VS Code and JetBrains can fail to load cloud provider credentials that work fine in your terminal. This applies to Amazon Bedrock, Google Cloud's Agent Platform and Microsoft Foundry, and the likely reason is that the IDE process didn't inherit your shell environment. You can fix it in either of two ways: set the provider's environment variables in the IDE's own settings, or launch the IDE from a terminal where those variables are already exported.